A bulk job that creates or updates many Zoom meetings or webinars should spread its calls over several host users, the Zoom plugin's `build-zoom-rest-api-app` skill (anthropics/knowledge-work-plugins) advises. Each user is allowed 100 such operations a day through the Zoom REST API, with the allowance renewed at 00:00 UTC. The skill files this constraint under the name Per-User Daily Limits.